**One faded, one backfired, one never ran**

Three attempts to improve a Claude Sonnet 5 retail agent by rewording its prompt ended without lasting benefit. Having it look up orders itself scored 79.8%, then 74.3% when re-run fresh, and stayed only because it didn't change cost. Restricting human transfers to explicit requests repaired 3 cases at the price of 10 others and was undone. The last idea promised 0.5 tasks where adoption required 2, so it was skipped. All three came from Anthropic's first tau2-bench retail search using `hillclimb` in the Claude API skill.